**Q: Do MCP Tasks survive the session budget cap?**

Not when they are the only calls running on their thread. An MCP Task is a call that an MCP server runs for longer than the usual MCP tool time limit. In Claude Managed Agents sessions with async tools (beta, header `managed-agents-2026-04-01`), if the session reaches its budget cap and nothing but MCP Tasks is running on a thread, the server cancels those tasks and ends their scripts.

It also closes every open call that those scripts have, and that includes calls that are waiting on you for an answer. This differs from the general rule at the cap, where open scripts and their open calls can continue.